Kenji, an integrations developer at a travel agency, wants a stored login in Claude Tag to cover a second host of a booking service. He remembers that omitted fields stay as they are and plans to leave the token out of his change.

That plan does not work for this edit. An Update Bundle Credential request, which changes a credential held by a Claude Tag Bundle, must include the secret in two cases. The first is when the update lets the credential match requests that it did not match before. The second is when it changes a setting in `auth`, which describes how the credential authenticates. Covering a new host falls under the first case.

```
POST /v1/organizations/claude_tag/bundles/{bundle_id}/credentials/{credential_id}
```

No response returns the secret, so Kenji needs his own copy of the token to send with the request.